**Briefing: credentials for Federation calls in the Claude API**

**Subject.** The Claude API has a set of organization endpoints named Federation, used to manage workload identity federation (WIF). This briefing covers which credential those endpoints take.

**The requirement.** Each Federation endpoint calls for an OAuth access token, and that token must have the `org:admin` scope.

**What does not work.** Admin API keys are not accepted. A script that holds only an Admin API key needs an `org:admin` OAuth access token before it can call a Federation endpoint.

**Where the token comes from.** There are two routes. The first is to log in with the scope named on the command line:

```
ant auth login --scope org:admin
```

The second is a workload identity federation rule, which can also supply the token.

**What the requirement covers.** It applies to all three groups of Federation endpoints, each located under `/v1/organizations/`:

- Federation issuers are managed at `/v1/organizations/federation_issuers`.
- Federation rules are managed at `/v1/organizations/federation_rules`.
- The workspaces attached to a rule are managed at `/v1/organizations/federation_rules/{federation_rule_id}/workspaces`.

Read-only calls get no exemption. Listing issuers, retrieving a single rule and listing a rule's workspaces need the same scoped token as the calls that create, update or archive something.

**Further reading.** The Claude API reference points readers of each Federation endpoint to the guide titled "Manage WIF with the Admin API".